**Briefing memo: the terms under which GitHub access in Claude Managed Agents is offered**

To: a colleague joining the integration work

Before you read any code, here is where the feature stands. GitHub access in Claude Managed Agents means two things: mounting a GitHub repository into the sandbox of a session, and connecting the agent to the GitHub MCP server so that it can make pull requests.

*Maturity.* The feature is in beta on every model. Requests need the beta header `managed-agents-2026-04-01`. Beta headers are the mechanism that opens experimental features and new model capabilities before they become part of the standard API.

*Where it runs.* The Managed Agents API offers GitHub access on three platforms:

- the Claude API
- Claude Platform on AWS
- Claude Models on Google Cloud (Anthropic managed)

The status is beta on all three, and each platform covers all of the models that the feature supports.

*Zero data retention (ZDR).* The feature is not eligible. One exception exists: self-hosted Managed Agents under Legacy ZDR. Sessions are stateful resources, and a session's transcript persists until the developer deletes it.

*HIPAA.* The feature is not eligible here either. That status belongs to Managed Agents as a whole and applies to all of its sub-features, GitHub access among them. The self-hosted exception concerns ZDR alone.

*Scope of those two statuses.* They apply to three endpoints: `/v1/agents`, `/v1/sessions` and `/v1/environments`. A GitHub workflow involves all three kinds of object, because the agent declares the GitHub MCP server, the session mounts the repository, and the session is created with an environment ID.